`has_dollar_amount_check` is an example of a plain-function input guardrail for a Python app on the Claude Agent SDK. It is application code, with no decorator. The function returns a tuple `(allowed, message)`: `(True, None)` when the user's text contains a dollar amount, and `False` with rejection text when it does not.

```python
import re

def has_dollar_amount_check(user_input: str) -> tuple[bool, str | None]:
    if re.search(r"\$\d+", user_input):
        return True, None
    return False, "I need a dollar amount to process this. Please include one (e.g., '$47')."
```